**Briefing: Security and Reliability in the SumUp Plugin for Claude**

**Subject.** The SumUp plugin for Claude helps developers integrate SumUp payments. This briefing summarizes its security and reliability claims and the resources that it works with.

**Security practices.** The plugin's marketplace listing says that it enforces SumUp's security best practices throughout development, and it names four:

1. API keys stay on the server side.
2. Raw card data handling is prevented.
3. Checkout creation happens server-to-server.
4. Transaction references must be unique, for duplicate prevention.

**Failure handling and testing.** The same listing claims that every implementation comes with strategies for handling failures and with validation test plans.

**Resources.** For live API access, the plugin connects to the MCP (Model Context Protocol) server that belongs to SumUp. It also ships with detailed reference documentation, which covers 18 integration types.

**Online coverage.** For teams that take payments online, the documented options include the Checkout Widget and the Checkouts API, two software development kits (the React Native SDK and the Swift Checkout SDK), webhooks, and alternative payment methods.

**In practice.** A developer who adds the Checkout Widget to a web shop with the plugin's help can, by the listing's account, expect the API keys to remain server-side and the checkout to be created server-to-server. The finished implementation should also include a failure handling strategy and a validation test plan.